**Dream status `canceled` (Claude Dreams API, beta)**

`canceled` means that a cancel request stopped a dream before it reached `completed` or `failed`. A dream is an asynchronous job in the Claude API's beta Dreams API that reads a memory store and past sessions, then writes a reorganized version of the store. If the dream's `outputs` array references a memory store, that store keeps what the dream wrote. The status itself is final, but the token counts in `usage` can keep changing after the cancel.